"Can we launch this as soon as it works, or does a regulator have to sign off first?" asks a product manager at a diagnostics startup, looking at a roadmap of several AI applications. According to Anthropic's Enterprise AI Transformation Guide for Life Sciences, the answer depends on what the software is. AI that meets the definition of a medical device requires FDA clearance or approval before deployment, and this includes software as a medical device, abbreviated SaMD. For each application on the roadmap, then, the deciding question is whether it meets that definition. If it does, clearance or approval comes ahead of launch. If the first applications don't qualify as devices, the guide still advises planning governance with future FDA oversight in mind. The product manager's governance plan should therefore account for that oversight even while the early projects fall outside the definition.